**Q: My nightly summarization job has no one waiting on it, so I'm thinking about batching. How can I work out what that would save before rewriting anything?**

Start with the full price list on the Claude Platform Pricing page, https://platform.claude.com/docs/en/about-claude/pricing, which includes the batch discounts. Find your model there and compare its base input and output prices with the discounted ones. For a worked case, take Claude Opus 5.5: its base prices are $4 per million input tokens and $20 per million output tokens, and the Batch API gives a 50% discount on both input and output, which comes to $2 and $10. If the job also uses prompt caching, those rates are listed on that same Pricing page.